Test is the third stage of the enterprise lifecycle for Agent Skills, and it evaluates a Skill in two settings. The Skill runs in isolation, meaning alone, and also alongside existing Skills, which is called coexistence testing. Before approving it for production use with Claude, reviewers verify triggering accuracy, output quality, and the absence of regressions across the organization's active Skill set.